An organization owner or admin can decide which Slack channels the holders of a role-based access control (RBAC) role may configure for Claude in Slack. When that list is set or replaced, the Compliance API feed at `GET /v1/compliance/activities` shows three values: the role (`role_id`), the channel total before the write (`previous_channel_count`) and the total afterwards (`channel_count`). These arrive on the activity type `ccr_role_channel_assignment_updated`. An excerpt for a role that went from two channels to five:

```json
{
  "type": "ccr_role_channel_assignment_updated",
  "previous_channel_count": 2,
  "channel_count": 5
}
```